**I handle our vendor contracts and heard that Anthropic changed how Claude uptime is measured. Does that affect the service level agreement we have?**

According to Anthropic, it does not. The change announced on December 11, 2026 concerns how the Claude status page measures uptime: it moved from a calculation based on posted incidents to one based on the share of requests that succeed in each five-minute window. In the same announcement, Anthropic stated that customer service level agreements (SLAs) don't change. The new request-based number on the status page is therefore a change in how uptime is displayed there, while customer SLAs stay as they were.